A developer at a recruiting software company sends a quick "hello" test through the workspace that serves its customers and gets a 400 error. A background job that summarizes résumés for one customer fails the same way, with `error.details.error_code` set to `storage_not_approved`.

That workspace has Enterprise Frontier Safeguards (EFS) on, which the company offers to its customers on Claude Platform. Two known causes of 400 approval errors match these symptoms.

For the customer's job, the check is whether the request carries an approved user profile ID. A request without one can be refused.

For the "hello" test, the cause is that the request is the company's own. The company should not send its own requests through that workspace.

The same checks apply when the code is `human_review_exemption_not_approved` or `access_transparency_not_approved`.